A team running a fork of Anthropic's On-Call Kit does not need to track upstream changes across the whole repository, since its copy is expected to go its own way. The README does suggest an occasional comparison with upstream for a single file, the one that contains the kit's safety rules. That file is `CLAUDE.md`.